Nadia works a help desk on a Windows PC. When the inventory program shows a confusing dialog, she takes a screenshot, saves it, finds the file, and attaches it to her question for Claude.

Claude Desktop v20.24353.0 (2027-01-05) shortened that routine for third-party (3P) deployments by adding other apps' windows to the @ menu in the Claude tab on Windows. Nadia opens the @ menu and picks the inventory program's window, and Claude gets a picture of that window. She can then ask what the dialog means.

The release announced this for Windows, so colleagues on other systems shouldn't count on it. An administrator who doesn't want the option can turn it off by setting `quickEntryScreenshotsEnabled` to `false`.